# How to Set Up the Synthetic Test Data Notebook and List a Template's Variables (Python)

These steps follow the Claude Cookbook notebook on generating synthetic test data for prompt templates (published August 16, 2024), which uses the `anthropic` Python package to call the Claude API.

**Step 1: install the packages.**

```python
%pip install -q anthropic IPython python-dotenv
```

**Step 2: load the key, create the client and choose the model.** The call to `load_dotenv()` reads `ANTHROPIC_API_KEY` from a `.env` file if one is present.

```python
import re
import anthropic
from dotenv import load_dotenv

load_dotenv()
CLIENT = anthropic.Anthropic()
MODEL_NAME = "claude-sonnet-5-5"
```

**Step 3: mark the variables in your template.** A variable is a placeholder wrapped in double curly braces, such as `{{thing1}}` or `{{thing2}}`. You are testing whether the prompt behaves well no matter which of many possible values fill those slots.

**Step 4: extract the variables.** A regular expression captures whatever sits between the braces, and the function hands back a set.

```python
def extract_variables(prompt_template):
    """Extract variables from a prompt template."""
    pattern = r"{{([^}]+)}}"
    variables = re.findall(pattern, prompt_template)
    return set(variables)
```

**Step 5: turn the names into text.** A second helper places the names one per line by joining them with newline characters.

```python
def construct_variables_names(prompt_template):
    """Construct a string of variable names from a prompt template."""
    variables = extract_variables(prompt_template)
    return "\n".join(variables)
```

For a template containing `{{thing1}}` and `{{thing2}}`, step 4 yields a set holding `"thing1"` and `"thing2"`, and step 5 yields a two-line string with one name on each line.